**Design note: keeping a ticket-tagging job on Claude Haiku 4.5 for now**

Our nightly job labels support tickets with Claude Haiku 4.5 on the Claude API. This note records three decisions.

**Identifier.** Claude models are addressed by model IDs, aliases and pinned snapshots. The alias `claude-haiku-4-5` is a convenience name that resolves to the pinned snapshot `claude-haiku-4-5-20251001`. We write the dated snapshot in our configuration so that readers see exactly which one we mean. Anyone unsure how the three kinds of name relate should read Model IDs and versioning in the Claude Platform documentation.

**Cost.** Base rates for Claude Haiku 4.5 are $1 per million input tokens and $5 per million output tokens. A month with 10 million input tokens and 2 million output tokens costs $10 plus $10, or $20. The Batch API takes 50% off both input and output, which would bring that month to $10. Prompt caching has separate rates: for this model, a cache read is $0.10 per million tokens, a 5-minute cache write is $1.25, and a 1-hour cache write is $2. Cache read prices differ by model, so these figures must be looked up again after a migration. The Pricing page has the full list, with batch discounts and caching rates included.

**Lifecycle.** Claude Haiku 4.5 is still available, with the status Active (legacy). Its retirement will come not sooner than October 15, 2026, which is an earliest date and not a fixed shutdown day. We will check the Model deprecations page, which gives lifecycle status and retirement commitments for every Claude model, and we will evaluate Claude Haiku 5.5, the current Haiku model, as the replacement.